**The requested model wasn't even tried: what happened?**

You recreate a Claude API message thread (beta) with `fallbacks`, and the fallback model answers without your chosen model getting an attempt. An earlier create request or unthreaded request for the same conversation probably fell back within roughly the past hour. Each answer delivered this way goes unstored and starts the hour over. A continue request can't be the cause and is never routed like this, nor does it occur under zero data retention or customer-managed encryption keys. The behavior is called sticky routing.